A custom knowledge base or retrieval-augmented generation (RAG) application on the Claude API may need answers whose citations are as good as those from web search. Document workarounds are unnecessary for this. The application's tools can return results that carry source attribution, and Claude then cites them automatically. The feature that makes this work is search result content blocks.